A legal intake form drafts case summaries, and its developer has long put the opening words "Summary of facts:" into the model's mouth as the last message. Switching from Claude Haiku 4.5 to Claude Sonnet 5.6 breaks every request.

This technique is called prefill: the conversation ends with an assistant turn for the model to continue. Claude Sonnet 5.6 refuses a prefilled final assistant turn with a 400 error:

```text
This model does not support assistant message prefill. The conversation must end with a user message.
```

Messages API code moving from Claude Sonnet 4.5, Claude Sonnet 4 or Claude Haiku 4.5 hits this breaking change. The final entry in `messages` must come from the user. Each prefill gets replaced according to its purpose; if the intake form's opener existed to skip a preamble, the system prompt can ask for a direct answer.